Copying a config file seemed like the quickest start. A news publisher's headline generator already talks to Claude in Amazon Bedrock (`bedrock-mantle`), so the developer reused its client, bearer token and model ID for a new fact-gathering agent. Nothing from the copied file worked.

Claude Managed Agents on Amazon Bedrock (beta) is reached through a different SDK client than the one for Claude in Amazon Bedrock (`bedrock-mantle`), and it accepts neither the bearer tokens nor the model IDs used there. In Python the right client is this one:

```python
from anthropic import AnthropicBedrock

client = AnthropicBedrock()
```

Requests are signed with an IAM role's credentials, so `AWS_BEARER_TOKEN_BEDROCK` must be unset. The agent's `model` takes an inference profile ID, for example `us.anthropic.claude-sonnet-5-5` in a US region.